Looking through a company's email, chat, documents and wikis normally means moving from one app to the next. Anthropic publishes a plugin that runs that search from a single place instead. Its primary target is Cowork, the agentic desktop application from Anthropic, and Claude Code can run it as well. The plugin lives in the knowledge-work-plugins GitHub repository under the name Enterprise Search.